**Our services connect Idira SWA to the Claude API in different ways. For the runbook, how do we inspect token claims in each case?**

Match the method to how the service gets its JWT-SVID, the token that Idira Secure Workload Access (SWA) issues for Workload Identity Federation:

- **spiffe-helper writes a file:** decode the file at `ANTHROPIC_IDENTITY_TOKEN_FILE` with `jq`.
- **A token provider fetches it in code:** set `SPIFFE_ENDPOINT_SOCKET`, then fetch a JWT-SVID and decode it, for example in Python with py-spiffe.
- **Python can't run there:** make a test call and read the claims on the **Authentication events** tab in the Claude Console.

Run the first two where the workload runs. Add a line to the runbook that forbids web-based decoders, since the token is a live credential.